A developer is building the backend of a hotel booking system in Java and wants it to draft replies to guest messages with Claude. She has exported her key in the shell but doesn't want to paste it into the code, and her editor can't guess which classes to import.

The Anthropic Java SDK covers this with one factory call, `AnthropicOkHttpClient.fromEnv()`, which creates the client that talks to the Claude API. No key appears in the call, and the SDK reads `ANTHROPIC_API_KEY` automatically. The client class lives in `com.anthropic.client.okhttp`, while `Message`, `MessageCreateParams` and `Model` belong to the `com.anthropic.models.messages` package.

```java
import com.anthropic.client.okhttp.AnthropicOkHttpClient;
import com.anthropic.models.messages.Message;
import com.anthropic.models.messages.MessageCreateParams;
import com.anthropic.models.messages.Model;

static void main() {
    var client = AnthropicOkHttpClient.fromEnv();
}
```